**Q: Does it matter whether `user.define_outcome` goes out before or after I connect to the event stream in Claude Managed Agents?**

It matters: connect first. The order for starting a session (one run of your agent) is to create it, open its event stream, and only then send the kickoff, which is the event that sets the agent working.

The rule is the same for both kinds of kickoff. `user.define_outcome` with a rubric is the default when the job is one deliverable, and `user.message` suits conversational sessions, streams of requests, and runs that change records in outside systems. Pick one of the two, never both, and send it after the stream is open. Code that sends the kickoff and subscribes afterwards has the steps reversed.